A round trip to your key management service (KMS) takes time, and Anthropic makes one for each data key that it needs wrapped or unwrapped by your key. The result can be slightly higher latency when stored data is written or read. The feature behind these calls is customer-managed encryption keys (CMEK), where the key in your KMS encrypts the data keys that protect what Anthropic stores.